# Four chores the `ant` CLI takes off your hands

Calling the Claude API from a shell with `curl` involves some mechanical work before and after every request. The Anthropic CLI, `ant`, absorbs four pieces of it.

**Writing the body.** With `curl`, the request is JSON typed by hand. With `ant`, the body is assembled from typed flags, or from YAML supplied on stdin.

**Getting a file into the request.** Writing `@path` makes `ant` read the file at that path and inline its contents. The substitution works in two places: inside a body passed on stdin, and inside the value of a structured flag. A long block of text can stay in its own file instead of being pasted into the command.

**Opting in to a beta.** Beta features depend on the `anthropic-beta` request header. Commands that start with the `beta:` prefix have the right header set for them, so there is no header value to look up or type.

**Reading the response.** The `--transform` flag accepts a GJSON path, an expression that selects fields from the JSON response. That removes the usual pipe into `jq`.

These conveniences apply broadly, since each Claude API resource is exposed as an `ant` subcommand. The common guideline "CLI for the control plane, SDK for the data plane" does not narrow that reach. It recommends `ant` for relatively static resources such as agents and environments, and an SDK for per-task work such as sessions, but both tools call one and the same API. The guideline settles where a call is best kept, and says nothing against what either tool can do.